**Halting Claude Code in the middle of a tool call**

Sometimes Claude heads in the wrong direction and you want the current action to end at once. Claude Code has a key that cancels the running tool call and leaves Claude waiting for what you say next, and that key is `Esc`. Check for queued messages, meaning those you typed and submitted while Claude was working. Any that are queued are what Claude Code sends following the stop.